A bookkeeper at a small crypto trading firm keeps a spreadsheet that says which wallet address belongs to which exchange or supplier. Her accounting system, TRES Finance, doesn't have those names yet, and she would rather not type them in one by one.

The `tres-import-contacts` skill handles this job. It belongs to the TRES Finance plugin for Claude Code, which lives in the `anthropics/claude-plugins-community` repository on GitHub. The skill reads a CSV or XLSX file that maps blockchain addresses to names and imports those mappings into TRES as contacts, meaning entries in the TRES address book. She gives Claude the file and uses one of the skill's trigger phrases, such as "import contacts", "bulk label addresses" or "here is my contacts spreadsheet, please upload it to TRES".